Behind the company load balancer, a car rental firm's fleet tool reads `X-Forwarded-*` headers to learn its public address. Connected to Claude, it starts producing URLs with an internal hostname.

This connection runs through an MCP tunnel in Claude Enterprise, whose proxy forwards requests to the firm's Model Context Protocol (MCP) server. The proxy removes `Cookie`, `Forwarded`, `X-Forwarded-*`, `X-Real-IP`, and similar request headers, and it adds no forwarding headers of its own. The `Host` header doesn't help either, because it holds the host and port of the route's internal URL.

A server that builds its public URL from `Host` or from forwarding headers needs the address set directly, so the developer puts the tunnel hostname in the server's configuration. For research preview tunnels, this applies on release 3.0.0 or later.